**How long a `$.ui.place` row lasts**

A row added with `$.ui.place` by a Claude Code mod (v2.1.314 or later) is not permanent. Three events remove it from the terminal transcript: the conversation ends, the user rewinds past the row, or the conversation is compacted. Compaction removes it only outside fullscreen rendering. Resuming with `--resume` does not restore the row, so the mod has to call `$.ui.place` again to show it.